**Q: I'm writing error handling for our Claude Enterprise marketplace check. The upload to `validate_archive` fails, and I want to branch on the specific reason. Where in the response is it?**

Read `error.details.error_code` in the response body. When Validate Plugin Marketplace Archive (`POST /v1/organizations/plugin_marketplaces/validate_archive`) in the Claude API returns one of its endpoint-specific errors, that field holds the code: `unsupported_charset` (HTTP 400) or `sandbox_egress_restricted` (HTTP 403).

Keep this apart from the codes inside a validation report. A 200 report carries `manifest_error_code` and per-plugin `error_code` values, which explain why the marketplace or a plugin didn't pass the check. This Plugins API endpoint serves Claude Enterprise organizations only; it is unavailable to Claude Platform (Claude Console) organizations and to those with HIPAA readiness enabled.